### One switch or two for packages and MCP?

*For a Claude Managed Agents cloud environment in Go, I thought allowing package managers on a limited network also covered MCP servers, like a general "allow extras" toggle. Wrong?*

Wrong, yes: they are two distinct settings. Under limited networking, `anthropic.BetaLimitedNetworkParams` has `AllowPackageManagers` for package managers and `AllowMCPServers` for MCP servers. Each takes its own `anthropic.Bool(...)` value, so you decide them separately. This fragment permits package managers but not MCP servers:

```go
Networking: anthropic.BetaCloudConfigParamsNetworkingUnion{
    OfLimited: &anthropic.BetaLimitedNetworkParams{
        AllowPackageManagers: anthropic.Bool(true),
        AllowMCPServers:      anthropic.Bool(false),
    },
},
```

To permit both, pass `anthropic.Bool(true)` to each field. The `Networking` field belongs to `anthropic.BetaCloudConfigParams`, which you supply through `OfCloud` when calling `client.Beta.Environments.New`.